Four million tokens cost $4 as ordinary input on Claude Haiku 4.5, at $1 per million. Storing the same amount through prompt caching is dearer: $5 at the $1.25 rate, or $8 at the $2 rate. The cheaper of those is the 5-minute cache write and the costlier is the 1-hour cache write. Fetching four million cached tokens costs only $0.40, because the cache read rate on this model is $0.10 per million tokens.